When someone asks Claude in Slack to reproduce a bug, the task doesn't run on that person's computer. The code and files Claude works with sit in a temporary environment that comes into being at the start of the conversation and gets thrown away once the conversation goes idle. This ephemeral sandbox is where Claude Tag, available on Team and Enterprise plans, does its work.